**Tool response design: identifiers and fields**

Tool response design for Claude aims at returning only high-signal information, and it involves two decisions. For identifiers, choose semantic, stable ones such as slugs or UUIDs over opaque internal references. For fields, keep just those that Claude needs in order to reason about its next step. A bloated response uses up context and makes it harder for models such as `claude-opus-5-6` to pull out what matters. In the Messages API, these responses are sent as `tool_result` blocks.